A buyer is free to choose a supplier bid other than the recommended one, and Claude is instructed to record that choice without arguing. The record notes any reason the buyer offered and carries `follows_recommendation: false`. A decision also needs a name, so Claude is told to ask for one if it is missing and to take it as stated, with no verification. The supplier-quote-request skill of Claude for Manufacturing stores that name in `decided_by`.